**Quick sanity check on a teammate's claim: K = 2 is enough for the plateau test in `/claude-api hillclimb`, true or false?**

False. When the workflow tunes a Claude app against a fixed eval in "until plateau" mode, K is the number of consecutive rounds in which the chosen target (a quality score, cost or latency) improves by less than a threshold called delta. K must be 3 or more, because two flat rounds are too few to call a plateau.

The rule has a second exit that your teammate may have missed. Every recorded metric other than the target is a guardrail, meaning it must not get worse beyond noise. Once a guardrail metric regresses outside noise, the loop stops and reports.